To get thinking from Claude Haiku 4.5 on a hard problem, the request has to turn it on and state a budget in tokens. This model does not work out the amount for itself, because that behavior belongs to adaptive thinking, an effort-steered mode that Claude Haiku 4.5 does not use. The request sets `thinking.type: "enabled"` and provides `budget_tokens`, and this mode is named manual extended thinking.